**Q: When exactly do I edit my existing Helm values for the MCP tunnel that replaces a compromised one, and is swapping the tunnel ID enough? (Claude Enterprise)**

Edit them after the Owner creates the new tunnel and before you install. The ID alone isn't enough, because three values change:

* `tunnel.id` takes the new tunnel's ID.
* `tunnel.domain` takes the new tunnel's domain.
* `tunnel.connectTokenSecret` names the Kubernetes Secret that holds the new connect token.

With Argo CD, make these changes in the Application. Reuse is ruled out if the old tunnel's banner said "This is a beta tunnel." In that case, start from a new `values.yaml`, because chart 3 refuses the values and images of the research preview's chart 2.